**Thinking tokens are counted at generation and again on resend**

Thinking tokens are the tokens a Claude model spends reasoning within a response. On the Claude API they belong to the output total of the response that generated them, so `output_tokens` already contains them and they should not be added on top. They appear a second way as well. An agent sends each response back whole in `messages`, thinking blocks included, and that thinking returns as input on the later requests of the conversation.